A 99% match with the original Python library was the result when engineer Liron Levin deployed a newly migrated PDF parser to production behind a feature flag. The other 1% of results had to be debugged against real customer data, which was sensitive and had to stay on-premises. Anthropic's customer story reports these figures for the Go library that the cloud security company Wiz built from pypdf using Claude Code.